Prospecting, warm signals and first-touch outreach are what outputs should center on for a Sales Development Representative (SDR) or Business Development Representative (BDR) using the partner-built Common Room plugin for Claude. Pipeline, deals, expansion and close timelines take that place for an Account Executive (AE) or Account Manager (AM). The framing follows the user's Persona in Common Room, a profile item of the signed-in user, as laid out in the plugin's `Me` context guide.